**Q: I heard the claude-api skill can render eval results with charts and clickable transcripts, but I can't find that script. What am I missing?**

You're describing `build-report.mjs`, the full eval viewer. It provides a sortable per-case table with every metric's score and side-channel columns, click-through transcripts with rendered tool calls and attachments, per-round diffs, and trend charts. Neither that file nor its `lib/` directory is extracted with the claude-api skill, so it is usually absent and your setup isn't broken. The only place to check is `shared/evals/report/` inside the extracted skill directory. If it isn't there, run `build-report-lite.mjs`, which is always extracted with the skill.